Effort is a Claude Platform setting that trades cost for intelligence, and Anthropic tested three levels of it on Claude Fable 5.1 using DeepResearch Bench II, a rubric-graded research benchmark, on November 3, 2026. Over the 44 tasks that every setting answered and the judge fully graded, `low` scored 60.2% at $3.85 USD per task, `medium` 62.1% at $4.77 USD, and `high` 62.5% at $6.10 USD. Moving from `low` to `medium` added 1.9 points. Moving from `low` to `high` added 2.3 points, with a 95% interval of 1.3 to 3.3.